**I always figured Anthropic keeps the instructions behind its Claude apps confidential. Is there really no way to read what Sonnet 5.6 is given there?**

You can read them, because Anthropic publishes them. On claude.ai and in the Claude apps, Claude Sonnet 5.6 runs with a system prompt, meaning a set of instructions supplied to the model ahead of the conversation. That prompt appears in the system prompts release notes on Claude Platform, on a page for this model: https://platform.claude.com/docs/en/release-notes/system-prompts/claude-sonnet-5-6.

Keep its scope in mind as you read. The page describes the prompt that Claude Sonnet 5.6 uses on claude.ai and the Claude apps, so treat it as a record of those products in particular.